Every job at a firmware shop needs its own prepared container with the right compiler inside, and the team wants an agent whose commands run there. They ask whether Anthropic has measured an agent wired up that way.

Anthropic's Terminal-Bench 3 evaluation, run August 27 to 28, 2026 on Claude Managed Agents, had that shape. Terminal-Bench 3 is a public benchmark of 74 terminal-agent tasks. For these runs, the platform's built-in tools were swapped out for two custom tools: a shell and a file editor. The evaluation harness executed both inside the container belonging to each task. The remaining settings were the platform defaults for external accounts, and each model ran twice at `high` effort.

The firmware team can therefore read those results as describing a custom-tool setup on Claude Managed Agents, not an agent using the built-in tools.